With a city marathon approaching, the race organizer's developer wants a second machine behind the bib-lookup MCP server's link to Claude, so that one VM is no longer the only path. He has blocked out a day to repeat the entire installation, certificates included.

Far less is required. An MCP tunnel on Claude Platform (research preview) deployed with Docker Compose can be replicated across hosts for availability, and the same tunnel token and certificates work on all replicas. He copies the `mcp-tunnel/` directory to the new VM, sets `TUNNEL_TOKEN` there, and starts the stack. In the programmatic flow:

```bash
export TUNNEL_TOKEN=$(sudo cat data/tunnel-token)
docker compose up -d
```

In the manual flow, `TUNNEL_TOKEN` is the value copied from the Claude Console. The export must be repeated in each new shell and after a reboot.